An engineering manager hears that the Model Context Protocol (MCP) banned servers from asking clients for things unprompted, and he wants to know how disruptive the change was before scheduling an audit of his team's servers.

SEP-2260 (created 2026-02-16, Final) reported that the rule matched existing practice. A scan of GitHub found that all existing implementations already sent server requests in association with client requests, except one repository owned by the SEP author with a contrived scenario. The proposal expected minimal to no impact, because sampling (LLM assistance) and elicitation (user input) within tool execution, resource reading and prompt handling stayed fully supported. The audit can be narrow: look for `roots/list`, `sampling/createMessage` or `elicitation/create` sent with no originating client request, such as from a background loop. For present requirements, the team reads the current MCP specification and its changelog.